# How to sort Zoom Phone configuration scopes by action

When an app both views and changes Zoom Phone configuration, its granular OAuth scopes (the scope strings listed per API endpoint) can be collected one action at a time. This procedure covers group policy, group phone settings, auto receptionist IVRs and call pickup groups, using the names in the granular scopes reference of the partner-built Zoom plugin in anthropics/knowledge-work-plugins. Every scope below is completed with `:admin` or `:master`.

1. **Collect the `read` scopes.** Group policy details come under `phone:read:group_policy`, and group phone settings come under `phone:read:group_setting`. An auto receptionist IVR is fetched with `phone:read:auto_receptionist_ivr`, and a call pickup group is fetched by ID with `phone:read:call_pickup_group`.
2. **Add `update` scopes for what the app edits.** Changing group policy needs `phone:update:group_policy`. Changing an auto receptionist IVR needs `phone:update:auto_receptionist_ivr`. Changing group call pickup information needs `phone:update:call_pickup_group`. The Groups table lists only a get endpoint for group phone settings.
3. **Add `write` and `delete` where they are listed.** Among these four resources, only `call_pickup_group` has them. Adding a group call pickup object needs `phone:write:call_pickup_group`, and deleting such objects needs `phone:delete:call_pickup_group`.
4. **Attach the suffix.** An app that gets and updates both group policy and IVRs with the `:master` variants ends up with these four scopes:

```text
phone:read:group_policy:master
phone:update:group_policy:master
phone:read:auto_receptionist_ivr:master
phone:update:auto_receptionist_ivr:master
```